How much has to be rewritten? That is the worry of a developer whose Go parking-garage assistant currently answers in complete messages and now needs live output. The assistant uses `NewToolRunner`, the Claude Go SDK's beta tool runner, which carries out Claude's tool calls in a loop.

The arguments can stay as they are. `client.Beta.Messages.NewToolRunnerStreaming` accepts the same shape: a `[]anthropic.BetaTool` slice, then an `anthropic.BetaToolRunnerParams` that wraps `BetaMessageNewParams`.

```go
runner := client.Beta.Messages.NewToolRunnerStreaming(
	[]anthropic.BetaTool{countFreeSpaces},
	anthropic.BetaToolRunnerParams{
		BetaMessageNewParams: anthropic.BetaMessageNewParams{
			Model:     anthropic.ModelClaudeOpus5_6,
			MaxTokens: 1024,
			Messages: []anthropic.BetaMessageParam{
				anthropic.NewBetaUserMessage(anthropic.NewBetaTextBlock("Is level 2 full?")),
			},
		},
	},
)
```

`countFreeSpaces` is the garage's existing tool, and `Model`, `MaxTokens` and `Messages` keep their values. Besides the constructor name, the consuming code changes: it iterates `runner.AllStreaming(ctx)`, which yields a stream of events for each API call.